An operations engineer for a research-assistant product wants a log line each time Claude Fable 5.2 declines and a backup model picks up the work, naming both sides of the handover. Refusal fallbacks, the beta Claude Messages API feature turned on by the `fallbacks` parameter and the `anthropic-beta: server-side-fallback-2026-07-01` header, record this in the response itself. The `content` array holds blocks with `type: "fallback"` that mark switch points, one for each model that ran and declined in this turn. In each block, `from.model` is the model that declined and `to.model` is the one that continued. From a raw HTTP response stored in `$response`, `jq` prints them:

```bash
echo "$response" | jq -r '.content[] | select(.type == "fallback") | "\(.from.model) declined; \(.to.model) continued"'
```

Sticky turns carry no such block even though a fallback model serves them.